Four URI schemes count as valid for Zoom Phone launches: `callto:`, `tel:`, `zoomphonecall://` and `zoomphonesms://`. When launches behave inconsistently, using one of these schemes is one thing to verify. The other checks are whether the client is both installed and signed in, and whether platform caveats have been handled. The scheme list and the checks appear in `skills/phone/troubleshooting/common-issues.md`, the Phone troubleshooting guide of the Zoom Plugin, a partner-built plugin for Claude.